`taskOutputMaxChars` was a Claude Code setting in the memory and context group that sized the output of the `TaskOutput` tool. It was removed in Claude Code v2.1.277. The `TaskOutput` tool was removed in that same version, so from v2.1.277 onward neither the key nor the tool that it applied to is part of Claude Code.